**A folder silently left out of sessions on Windows**

On Windows, every session in a project can lack one of the project's folders after Claude Desktop moves from a cloud provider to Claude Enterprise, and no message explains why. The cause is a listed folder located within the Claude app's own data folder. The repair has three parts: add the folder the user wants under **Context**, transfer files from the incorrect folder to the new one, then remove the incorrect folder from the project. To spot it, the user hovers over the folder names under **Context** and looks for a path containing `cowork-user-files\Projects`.